**Q: We're pushing a few MCP servers to all employees through the Claude Desktop config, including the Gmail one. What do I hand to the network team?**

Go through each entry in `managedMcpServers`, the key that configures managed MCP servers in Claude Desktop on third-party (3P), and collect its hosts for the perimeter firewall. Start with the host of the server URL. Then add `oauth.authorizationServer` and `login.microsoftonline.com` where they are configured. For Google's Gmail server, include `gmail.googleapis.com` as well.

The server URL alone is therefore not always the full list. The firewall rules can be written by hostname (SNI), without path-level rules.